A snippet-sharing site already holds 1024-dimensional vectors from Voyage AI's `voyage-code-4` (Anthropic offers no embedding model). The team wants a smaller index without sending every snippet through the API again.

That is possible because Voyage AI models with multiple output dimensions, including `voyage-code-4`, produce Matryoshka embeddings: coarse-to-fine representations inside one vector. Stored vectors are shortened by keeping the leading dimensions and then normalizing again to unit length.

In Python with NumPy, where `embd` is the list of stored vectors:

```python
import numpy as np

v = np.array(embd)[:, :256]
row_norms = np.linalg.norm(v, axis=1, keepdims=True)
if np.any(row_norms == 0):
    raise ValueError("Cannot normalize rows with a norm of zero.")
resized_embd = (v / row_norms).tolist()
```

The slice keeps the first 256 dimensions, and the zero check prevents division by zero. Restoring length 1 keeps dot product equivalent to cosine similarity.